**I run our website and want a Flipsnack catalog to appear on one of the pages. Can Claude give me the snippet, and what can I adjust?**

Through the Flipsnack connector, Claude can generate the HTML embed code for a flipbook collection in your Flipsnack account. Two things are adjustable. The dimensions can be either fixed or responsive, and you can set a starting page for the embedded flipbook. You might, for instance, ask for responsive embed code for your catalog with a particular page as the starting point. The connector lists a tool named `collection_get_embed`, and it requires admin access to a Flipsnack workspace on a paid plan.